Syntax and schema mistakes in a plugin can be found on your own machine before any push, provided Claude Code is installed. The local check reports every error or warning along with its file and field, and it prints `✔ Validation passed` once nothing is wrong. This step is optional for submitting to the Claude plugin directory. The command is `claude plugin validate`, started from the parent of the plugin folder and given that folder's path:

```bash
claude plugin validate ./your-plugin
```